A software vendor runs a release-notes generator on Claude and has buckets on two clouds. Its retry loop keeps resending an attach call for the Amazon S3 bucket, receiving the same 400 each time: `error.details.error_code` is `storage_verification_failed`, and `error.details.failed_checks` holds one object whose `check` is `transcripts_support`.

This failure arises when the Claude Admin API attach request for External Storage refuses the bucket named in `transcripts_storage`, under customer-owned storage with Enterprise Frontier Safeguards (beta). The right response depends on the cloud. On Amazon S3, sending the request again doesn't help, and the object's `message` gives the reason. On Google Cloud Storage, the developer does what the `message` says and then resends.

He stops the retries for S3 and reads the `message`. For the Google Cloud Storage bucket, the script resends only after the described fix is made.